**Diagnostic checklist for a Claude MCP connector**

The diagnostic checklist is a seven-step procedure for developers whose Model Context Protocol (MCP) server fails as a connector in Claude, on claude.ai or in the desktop app. Its steps follow the order in which Claude meets each cause while connecting:

1. Public DNS resolution
2. Public reachability
3. No redirect
4. No WAF (web application firewall) block
5. Discovery metadata
6. Cross-host hint
7. Collect the reference ID

A developer should work through all of these before filing an issue with Anthropic.